**Q: Our designers want full control over how video is rendered. We were planning on Zoom's UI Toolkit because we assumed it's the option for custom layouts. Is it?**

It's the other way around, going by the "SDK Selection Guardrail" in the UI Toolkit preflight runbook of the partner-built Zoom plugin (anthropics/knowledge-work-plugins). The guardrail says to use the UI Toolkit for a low-code, prebuilt Video SDK UI, and to use the raw Video SDK for full custom rendering and control. A team that needs complete control over rendering falls under the second case, so the raw Video SDK is the runbook's recommendation. The UI Toolkit suits a team that wants a ready-made interface with little code.